On a train with no signal, a developer extending a C# karaoke-queue bot needs the exact spelling of a class in the Claude API C# SDK. The NuGet package is already on the laptop, and its DLL can be searched as text:

```bash
strings ~/.nuget/packages/anthropic/*/lib/*/Anthropic.dll | grep -i websearch
```

The word after `grep -i` is any search term, matched without regard to case. This method is fast and sufficient for locating class and property names.

It has one blind spot. Wire-format field names, the snake_case names that the API uses such as `output_tokens` or `stop_reason`, do not appear in the `strings` output, because the DLL stores them differently. An empty result for `stop_reason` therefore says nothing about whether the SDK has the field. The C# property is the PascalCase equivalent, `response.StopReason`, and it can be written directly.